**`enabled: false` in the Claude Tag API**

Setting `enabled` to `false` turns Claude off in a Slack channel, and it is the right way to keep Claude out of that channel. Removing the channel is not a substitute: a removed channel goes back to its workspace's settings, and those can turn Claude on again. The Claude Tag API is in beta for Claude Enterprise organizations. `CHANNEL_ID` is the channel's Claude Tag `id`, which starts with `slch_`.

```bash
curl -X POST \
  "https://api.anthropic.com/v1/organizations/claude_tag/slack_channels/$CHANNEL_ID" \
  -H "content-type: application/json" \
  -H "x-api-key: $ANTHROPIC_API_KEY" \
  -H "anthropic-version: 2026-10-21" \
  -H "anthropic-beta: experimental-claude-tag-2026-10-21" \
  -d '{"settings": {"enabled": false}}'
```